**Q: I assumed nothing in my shell runs until I approve Claude Code's first Bash command. Is that right?**

Not quite. Claude Code has a head start that can run your shell startup files while Claude is still writing the session's first Bash command, which is before the permission prompt for that command appears.

If you don't want that, set `CLAUDE_CODE_DISABLE_SHELL_HEAD_START` to `1`:

```bash
export CLAUDE_CODE_DISABLE_SHELL_HEAD_START=1
claude
```

On Windows, the same variable also turns off PowerShell's early start. There you can set it from PowerShell with `$env:CLAUDE_CODE_DISABLE_SHELL_HEAD_START = "1"` before running `claude`. The variable requires Claude Code v2.1.327 or later.